**Five or more commands in one plugin**

Five commands is the point at which the plugin-dev plugin's command-development reference advises Claude Code plugin authors to start grouping their slash commands. At 5 or more, related command files can be gathered into folders under `commands/`, for instance review commands together and deployment commands together. Each folder's name then serves as a namespace, and commands organized this way are known as namespaced plugin commands.